**Q: My understanding is that the point of merging two subagents in the single-agent-loop-kit is to get rid of the handoff between them. Is that right?**

Yes. That is the benefit given in step 2, "Merge two subagents," of Anthropic's single-agent-loop-kit, a reference implementation for moving a router-plus-subagents system toward one agent loop. In its words: "Merging removes a handoff, and with it the summary that gets lost in the handoff." A handoff is the point where work passes from one subagent to the next, and the kit treats the summary passed along there as something that gets lost. The step is used for pairs that chain on each other's output, read the same data, or run together in most traces.